Opening a chat, prompting edits to a summary, and tailoring the instructions in one's own words are three ways that end customers might get open-ended output from a product that summarizes their meetings. If any of them yields such output, Claude Platform classifies the offering as promptable. Where the developer alone writes the instructions and end customers have no way to extend or alter them, the instructions are limited and the offering is non-promptable. The product in both cases is a meeting recap.